**Handoff note: the changelog job on Claude Managed Agents**

You are taking over a job with two scripts. The launcher is Python and the collector is TypeScript. Both use the beta namespace of the SDK.

The launcher starts a session for an agent that already exists:

```python
session = client.beta.sessions.create(
    agent=agent.id,
    environment_id=env_id,
    vault_ids=[vault_id],
    resources=[{
        "type": "github_repository",
        "url": "https://github.com/owner/repo",
        "authorization_token": os.environ["GITHUB_TOKEN"],
        "checkout": {"type": "branch", "name": "main"},
    }],
)
```

`agent.id` is the value that `client.beta.agents.create` returned. The other three arguments give the environment, the list of vaults and the list of resources, which here holds the repository.

You will not find a secret in the agent definition, because both credentials arrive in this call. The vault named in `vault_ids` contains the OAuth credential for the GitHub MCP server, whose tools include `create_pull_request`. The `authorization_token` on the resource is the repo clone token. Keep them apart in your head: the clone token does nothing to authenticate the MCP server.

The agent also saves a changelog draft under `/mnt/session/outputs/`. The collector retrieves it from the Files API in two steps:

```ts
const outputs = await client.beta.files.list({
  scope_id,
  betas: ["managed-agents-2026-04-01"],
});
// then, for each listed file's id:
const response = await client.beta.files.download(id);
```

`scope_id` ties the listing to one session and returns the files which that session wrote to the outputs directory. Leave it in place when you edit the collector. A listing with no filter returns all files uploaded to our account, and the download step would then be working from the wrong set.